**I left the end date off a cost report request to the Claude Enterprise Analytics API, and the last few hours look suspiciously low. What range did I actually get?**

Without `ending_at`, the cost and usage endpoints end the range at whichever comes first: the current time, or 31 days after `starting_at`. With a recent `starting_at`, that means the range runs up to now, which can be later than the data has been refreshed. Look at `data_refreshed_at`, a timestamp included in cost and usage responses. Anything after that time is incomplete, which would explain your low tail. It isn't a completeness guarantee in the other direction, though: data from before `data_refreshed_at` might also be incomplete. The default also means an old `starting_at` gives you only 31 days unless you set `ending_at`.